`role` and `content` are the core fields of each message in a remote (cloud) session transcript from the Compliance API for Claude Enterprise. `role` is `user` or `assistant`, and `content` is an array of `text`, `tool_use`, and `tool_result` blocks. Four more fields accompany them: `id`, `created_at`, `sent_by_user_id`, and `content_unavailable`.

```json
{
  "id": "csev_01BcDeFgHjKmNpQrStUvWxY4",
  "role": "assistant",
  "created_at": "2026-07-01T17:04:06Z",
  "content": [
    {
      "type": "text",
      "text": "I'll start by reading the spreadsheet...",
      "truncated": false
    }
  ],
  "sent_by_user_id": null,
  "content_unavailable": false
}
```